A two-person team runs a plant-care journal on a single server, and they want that server to prove its identity when gardeners log in with Claude accounts. They have no identity provider issuing tokens to the server.

A client secret fits. With signing in with Claude (beta), a confidential client, the type for apps with a back end, can authenticate with a secret as the alternative to a signed JWT. In the Claude Console, one of them opens the app's **Client authentication** tab, clicks **Create client secret**, and follows the prompts.

The Console displays the secret only once, so it has to be copied at that moment. It belongs on the back end and stays out of the source code, which rules out committing it to the journal's repository.